Neither a resignation nor a revoked role ends the timed agent runs that a person set up in self-hosted Claude Managed Agents; the server goes on opening sessions under their name. An administrator stops them for good by archiving. First find the person's subject in the identity provider, which is the `sub` claim unless `subject_claim` points to a different one. Then list their scheduled deployments by that subject, confirm the creator on each result, and archive every deployment they created.